Data handling on Claude in Microsoft Foundry is the topic to review before sending data if a team has data retention or HIPAA requirements. Three points frame the relationship on this platform. Anthropic acts as an independent processor for Microsoft. Customers who use Claude through Microsoft Foundry are subject to Anthropic's data use terms, found at https://www.anthropic.com/legal. The safety and data commitments for the service are provided by Anthropic.